**Q: My customer calls run long. For the proposal-builder skill in Anthropic's Small Business plugin, the meeting summary should be what Claude works from, since that's where the key points end up. Correct?**

No. The skill's discovery extraction reference, its guide to pulling job details from raw material, tells Claude to read the whole transcript. It calls call and meeting transcripts "the richest input" and says the useful details usually sit in the middle of the conversation rather than in the summary. One example it gives is a constraint mentioned in passing, "We can only get in after 6", which drives cost and never appears in a scope list. If you have the full transcript, that is what Claude is meant to read.